**How to see, change and clear the active matter in the commercial-legal plugin**

The commercial-legal plugin in the GitHub repository anthropics/claude-for-legal includes a matter-workspace skill. A matter workspace keeps one client's or engagement's context apart from every other, and each matter is named by a slug, a lowercase hyphenated label such as `zenith-renewal`. Workspaces are off by default and are meant for practitioners with multiple clients.

**1. See what exists.** Run `/commercial-legal:matter-workspace list`. The skill enumerates `matters/*/matter.md`, takes each matter's status from the file's front-matter or first few lines, and prints a table with six columns: Slug, Client, Matter type, Status, Opened and Active. An `*` marks the active matter. Matters in `_archived/*`, if there are any, appear under their own "Archived" heading.

**2. Move to a matter.** Run `/commercial-legal:matter-workspace switch zenith-renewal`. The skill first confirms that `matters/zenith-renewal/matter.md` exists, and offers `/commercial-legal:matter-workspace new zenith-renewal` if it doesn't. Otherwise it edits one line in the practice-level CLAUDE.md, the plugin's practice profile:

```
Active matter: zenith-renewal
```

Read the matter.md summary that it then shows, which is there so that you can confirm you are on the right matter.

**3. Step back to practice level.** Run `/commercial-legal:matter-workspace none`. The `Active matter:` line is set to `none — practice-level context only`, and the skill confirms with you.

**What switching does not control.** The matter-workspace skill does not auto-route outputs. It tells the substantive skill, the one doing the legal work, which folder is active, and that skill decides where to write and what to put there. Nor does the matter-workspace skill judge whether reading across matters is appropriate: it reads the `Cross-matter context:` flag in the practice-level CLAUDE.md and obeys it.